**Q: All of our users finished the Claude for Government Web import, so I've been telling leadership we now hold a full copy of what was in the web app. Is that accurate?**

That overstates it. The Claude for Government Web import copies a user's own conversations and projects from the retired web app, but it isn't a complete record of that user's data. Files that a user added to a colleague's project are one example of what gets left out, and that example isn't the whole list. If someone uploaded a document to a teammate's project in the web app, their import doesn't bring that file along. For a legal hold or records request that covers the web app, contact your Anthropic representative.